**The last box on the ticket**

A parking-payments app has a scheduled job that manages workspaces in the company's Claude Console organization. The job now runs on a new secret, and its calls have been checked. One box on the ticket remains empty, "dispose of previous credential", and the on-call developer isn't sure what action closes it.

The credential is a Console Admin API key, a stored secret that belongs to the organization rather than to a person and reaches the whole organization. Replacing it ends with deleting the old key on the **Admin keys** page in the Claude Console, at https://platform.claude.com/keys/admin-keys.

Two similar pages are the wrong destination. The Console's **API keys** page lists Developer API keys, which call Claude. The API settings page in claude.ai is where Enterprise Admin API keys are deleted.